**The Opus vote budget in math-olympiad**

On the Opus tier, the math-olympiad skill combines two kinds of verifier. Five general verifiers vote on the proof with thresholds of 4 confirms or 2 refutes. Alongside them, one dedicated verifier is assigned to each pattern in the file `verifier_patterns.md`, which yields 12 targeted attacks. Whenever a pattern-specific verifier reports HOLE FOUND, that result counts toward refute. The skill is a Claude Code plugin for competition math with adversarial verification, located in anthropics/claude-plugins-official, and these defaults appear in `model_tier_defaults.md`.